A company summary from S&P Capital IQ (CIQ) is treated as raw material, not finished text, when the S&P Global tear-sheet skill builds an equity research page. Claude is instructed never to copy that summary word for word, and to turn it instead into two or three concise, thesis-oriented sentences of its own written for analysts. Those sentences make up the Business Description of the Equity Research Tear Sheet.